**Where cache-creation tokens appear in the legacy usage report**

Input tokens spent on cache creation show up as two separate counts in every usage row of the Claude API's legacy token usage report, available to Claude Enterprise organizations through a key with the `read:analytics` scope. One count is `ephemeral_1h_input_tokens` and the other is `ephemeral_5m_input_tokens`, as in this fragment from `GET /v1/organizations/analytics/usage_report`:

```json
"cache_creation": {
  "ephemeral_1h_input_tokens": 0,
  "ephemeral_5m_input_tokens": 0
}
```

Both are nested inside the row's `cache_creation` object. Teams building something new should use `GET /v1/organizations/analytics/usage` instead.